Connecting Claude directly to the TikTok Ads platform is the job of a server built on the Model Context Protocol, abbreviated MCP. Developers and advertisers are the people it is meant to serve, according to the Claude marketplace page that presents it, and that page calls it a standardized bridge between Claude and TikTok Ads. Its name is the TikTok for Business MCP Server.